**`allowed_roots` vs `read_only_roots`: what does each one do, and why do I see three spellings?**

Both are confinement options of `AgentToolContext`, the SDK helper behind the tools in a self-hosted Claude Managed Agents sandbox.

`allowed_roots` widens reach. By default `read`, `write`, `edit`, `glob` and `grep` are held to the working directory, and each directory in this list becomes reachable too. `read_only_roots` narrows what can change, because `write` and `edit` refuse any path under a directory listed there.

The spellings are naming variants of the same two options across the SDKs: `allowed_roots` / `allowedRoots` / `AllowedRoots`, and `read_only_roots` / `readOnlyRoots` / `ReadOnlyRoots`.

Keep their scope in mind. They are a guardrail for the file tools only, and `bash` runs unconstrained by either list.